**I allowed a tool, yet some of its calls keep landing in my `canUseTool` callback. What can't an allow rule cover?**

In the Claude Agent SDK, no allow rule approves these calls:

- `AskUserQuestion`
- MCP tools marked `_meta["anthropic/requiresUserInteraction"]`
- connector tools your organization set to `ask`
- custom tools your application marks `always_ask`
- `RemoteTrigger` calls that create, change, or run a cloud scheduled task
- recognized `rm` and `rmdir` removals of critical paths
- a file-reading tool's reads from a network path

They can reach the callback, your function for deciding calls that need approval, despite an `allowedTools` or `allowed_tools` entry. The `dontAsk` permission mode differs: there, Claude Code denies most of them without calling your callback.